A board-game café runs a TypeScript web front end, a C# loyalty service and a small Rust tool, and all three must use the owner's in-house function for Google access tokens. The developer copies the Python option name into each and finds that it doesn't match.

On Claude Models on Google Cloud (Anthropic managed), the Claude API reached through a Google Cloud project, this option is the token provider: a function or token source that returns an access token, set when you create the SDK client. The base name is `token_provider`, as in Python, and it varies by language:

| SDK | Name |
| --- | --- |
| TypeScript | `bearerTokenProvider` |
| C# | `GoogleCloudClientOptions.TokenProvider` |
| Rust | `Auth::token_provider()` |
| Go | `TokenSource` |
| Java | `.bearerTokenSupplier()` |
| PHP | `tokenProvider` |

The client requests a token on every call and leaves caching to you, except in Go, which caches until the token expires.